In a podcast-production tool, a lead agent asks a helper to summarize a long transcript. Later the host wants timestamps added, and the developer's prompt tells the lead to brief a fresh helper with the whole transcript again.

That repetition is unnecessary with subagents in Claude Managed Agents (beta). A subagent is an agent that the lead delegates to directly, and it works in its own session thread, an event stream with its own conversation history. The thread is persistent and stays available until you archive it. The lead can send a follow-up to a subagent it called earlier, and the subagent still has everything from its previous turns.

She rewrites the prompt so revisions go back to the original summarizer. This holds for subagents only: the agent cannot send follow-ups to the threads of a workflow run, the background program that runs many agents.